**Q: When does an infringement chart from the `/claim-chart` skill get an extra equivalents row next to a literal one?**

A: Step 4.5 of the patent workflow in Anthropic's litigation-legal plugin covers this. In infringement mode, Claude is told to produce a paired doctrine of equivalents (DOE) candidacy row in two situations. One is an element charted as `literal` where the accused feature is structurally similar but not literally identical. The other is an element whose `literal` mapping turns on a contested construction, including where DOE would be the attorney's fallback under the narrower reading. The row is skipped when DOE is inapplicable because the element reads literally on the accused product beyond dispute. A footnote saying "DOE analysis is separate" cannot replace the actual mapping.